Could a developer be charged unexpectedly for a call that was meant to be paid by a customer's Claude organization? It can't happen that way: when the customer can't be billed, the Claude API turns the request down. Paying for it is a deliberate second step, in which the developer resends the request as self-paid, provided Anthropic hasn't limited its organization to billing customers. This refusal rule is part of Linked billing, in beta on the Claude API.